**Do I have to loop over my skill directory and open every file myself, or does the Anthropic Python SDK have a helper?**

It has one: `files_from_dir`, imported from `anthropic.lib`. Give it the path of the local directory that holds `SKILL.md`, and pass the result as `files` when you create the custom skill for Claude Managed Agents (beta):

```python
import anthropic
from anthropic.lib import files_from_dir

client = anthropic.Anthropic()

skill = client.skills.create(files=files_from_dir("example_skill"))

print(skill.id)
print(skill.latest_version_id)
```

On the returned object, `skill.id` is the new skill's `skill_*` ID, the value that goes in `skill_id` when you attach the skill to an agent. `skill.latest_version_id` identifies the skill's latest version. Agents on Amazon Bedrock don't use the Skills API and get skills from folders.